`organization_not_in_config` is the reason that an organization's own unmapped agents log in the Claude Tag gateway sample while the control subject in the config still holds the example's placeholder organization ID. The fix is to replace that value with the Control subject from the Claude Tag **Connect a gateway** dialog. Other entries under `principals` do not count as naming an organization. When the config has neither a control subject nor an `organization_principals` entry, every unmapped agent logs `unmapped_subject`.